"Match your prompt style to the desired output" is one of the ways to control response formatting given in Anthropic's article "Best practices for prompt engineering for 2026" (November 10, 2025). The article says the formatting style used in a prompt may influence the style of the AI's response, and it presents this as a possible influence, not a certain one. Its practical advice follows directly: if you want minimal markdown in the output, reduce the markdown in your prompt.